The adoption gates of an eval-driven Claude cost-reduction search reject two outcomes that look like partial successes. One is a cost tie with the right mechanism, where the predicted effect shows up but cost does not fall: the edit didn't bite. The other is a cost win with the wrong mechanism, where the bill drops for a reason nobody predicted. That is an unexplained confound, and it will not survive contact with production.